A person who uses a themed Code session in Claude Desktop and hears no audio should look at the session's title bar, because pressing the speaker there is what lets a theme's sound play. Nothing is played before that press. Sound arrived together with message styles as additions to plugin themes, and the release that added both was Claude Desktop v6.28899.6 on 2026-11-20.